Dana administers two tool servers for her team's coding setup, one named `a` and another named `a__b`. She had approved the first with a short rule and wants to be sure that approval does not quietly cover the second.

Claude Code 2.1.299 settled this for MCP servers, the external servers whose tools Claude can call. Allow rules were changed to reach only the server they name, so `mcp__a` no longer allows a server called `a__b` or `a_`. A rule should be written with the server's whole normalized name:

```
mcp__<server>__*
```

The same release applied the idea to agent `tools:` lists, which now take only the named MCP server's tools. If Dana wants an agent to use a server whose name contains `__`, she lists it as `mcp__<whole name>__*`, which for her second server means `mcp__a__b__*`.